**Which paths take `{directory_connector_id}`**

`{directory_connector_id}` is the path parameter of the `connector_requests` and `connector_request_blocks` endpoints in Claude Enterprise's Connectors API, a beta that organizations with HIPAA readiness enabled can't use. Its value is the `directory_connector.id` of a request or block. The other parameter, `{connector_id}`, holds a connector's `id`.

```
GET /v1/organizations/connectors/{connector_id}
GET /v1/organizations/connectors/{connector_id}/rbac_roles
GET /v1/organizations/connector_requests/{directory_connector_id}
GET /v1/organizations/connector_requests/{directory_connector_id}/requesters
GET /v1/organizations/connector_request_blocks/{directory_connector_id}
```

All five require `anthropic-beta: ce-connectors-2026-09-16`.